**We're replacing manual Claude Console setup with a provisioning script. Will the secrets behave identically?**

Only if the script sets `injection_location`, the object whose `header` and `body` booleans control where in a request the secret is substituted. For environment variable credentials in Claude Managed Agents (beta) vaults, the two creation paths start from different defaults.

A credential created in the Claude Console has header injection only, unless someone enabled body injection in the Console form. A create request that omits the `injection_location` object entirely enables both header and body. A script that skips the field would therefore produce broader credentials than your default Console ones. To match the Console default, send `"injection_location": {"header": true}`, since a field omitted inside the object defaults to `false` on create.